Several colleagues at an architecture firm write to the same agent session, and Noor wants her viewer to show who said what. Her stopgap prefixes every message with a name typed by hand, and her renderer assumes that all messages are plain text.

Managed Agents sessions on Amazon Bedrock describe each message more fully. The beta List Events endpoint, `GET /anthropic/v1/sessions/{session_id}/events`, returns `user.message` events with three required fields besides `type`. The `id` is a unique identifier that starts with `sevt_`. The `content` array holds text, image, document or redacted blocks, so her renderer needs a case for each of the four kinds. The `sent_by` field identifies the caller that sent the event. It is null when no sender was recorded, so Noor adds a fallback label for that case.